# Claude on call with Claude Tag

Not every incident begins with a monitoring script. Some arrive through workplace communication apps, for instance as a Slack message at 10 p.m. asking for an urgent fix. Claude Tag, which is in public beta and currently available in Slack, makes Claude a member of channels like an incident channel under its own identity. Each new incident therefore gets a first responder, and the response becomes part of the maintenance loop and of the memory available for future incidents.

Because the work happens in the channel, the conversation and the team's institutional knowledge stay there. Anyone in the channel can guide the response and act on it. Team members can test hypotheses, explore options and investigate in real time, and the channel history adds to auditability.

Closing an incident involves two further actions. With access to MCP (the Model Context Protocol), Claude verifies that the affected metric has returned to baseline and confirms this in the thread. It also writes the post-mortem to a version-controlled lessons file, which later investigations can read.

Claude Tag takes on work other than incidents as well. Whether it is tagged on a ticket over MCP or asked directly in the channel, Claude triages the request by size. A small, well-bounded fix is delivered as a PR that goes through the review gate. Anything larger is written up as `intent.md`, the planning document of Stage 1 (Plan) in the AI-native SDLC playbook, and at that point the loop begins feeding itself.